An engineer for a gym chain deploys the hosted version of a membership assistant with his own configuration, and every attempt to publish a change is held. He needs to know where approval is supposed to happen. The anthropics/commerce-agents repository has three host approval surfaces for merchant changes:

- the portal's `/changes/{change_id}/apply` route in `examples/demo_common/merchant.py`
- `MerchantToolset.host_approve` in `merchant_agent_sdk/merchant_tools.py` for the Agent SDK runtime, prompted per change by `merchant-agent/runtime-agent-sdk/main.py`
- `always_ask` on `apply_change` in the hosted manifest

His deployment uses the third. In that case the MCP server's config has to set `require_host_approval=False`. The server's `default_config` already does so, but a config that a developer passes in must set it too, or every apply is held. Adding that setting to his custom config addresses the problem.